**Running a task on each GitHub release, set up in the browser**

Samir coordinates launches for a small software company. Whenever a release is published on GitHub, he manually starts a saved cloud job that drafts customer announcements, and sometimes he forgets.

The job is a Claude Code cloud scheduled task (formerly a routine, in research preview), and a GitHub trigger can start it automatically. On the web:

1. Go to claude.ai/code/routines, click the task, open the menu next to its name, and select **Edit**.
2. In the **Edit scheduled task** dialog's **Trigger** row, click **+** and select **GitHub event**.
3. Change the repository if needed, choose an event, and optionally add filters.
4. Click **Save changes** at the bottom of the dialog to apply the trigger.

The Claude GitHub App must be installed on the repository, and the web UI prompts for it when it's missing. GitHub events can't start a task whose runs each open a new project thread.